**Just sent a few test requests through Claude Platform on AWS and the Usage page shows nothing. Broken? Also, how does Usage differ from Cost?**

An empty page right after a call doesn't mean something failed: data on the Claude Console **Usage** page can take a few minutes to appear after a request, so check again shortly.

The two pages measure different things. **Usage** shows token usage by model, workspace, and dimension. **Cost** shows cost breakdowns by model and workspace.

On the AWS side, AWS Cost Explorer shows the aggregated Claude Consumption Unit (CCU) line item. For a breakdown by model or workspace, use the Claude Console **Cost** page.